**Is deleting a CMEK the same as disabling it?**

I assumed deleting and disabling our key were about equivalent for a Claude Platform workspace, and that we could recover from either. Right?

**Answer:** No, only one of them is recoverable. With a customer-managed key (CMEK), meaning a key you keep in AWS KMS, Google Cloud KMS, or Azure Key Vault that Anthropic encrypts your workspace data with, revoking or disabling is fixed by re-enabling the key or restoring Anthropic's access to it. Deleting the key can't be undone. Attaching a key is also permanent, so you can't swap a replacement key into that workspace; a different key requires a new workspace. Customer-managed keys are available through Enterprise Frontier Safeguards, which is in beta, or through Enterprise Data Controls.